For HIPAA-regulated workloads, Anthropic opened up a Claude Platform capability that lets agents work in software by viewing screenshots and then clicking, typing, and scrolling. The condition is that the work falls under Anthropic's BAA, its business associate agreement. The capability in question is computer use, and Anthropic announced this eligibility as part of making it generally available.